A small architecture studio has tried two project trackers, and both were abandoned within weeks because the designers kept talking in Slack and forgot to update the second tool. Faisal Nkosi, who runs the studio's operations, asks whether task tracking could happen where the conversations already are.

Chaser, a plugin in the Claude marketplace, makes that claim. According to its listing, a team using Chaser creates, assigns and tracks tasks right inside Slack conversations instead of switching to a separate tool. The listing also says there is "no new app to learn and no training required." These are Chaser's own statements about its product. For Faisal, the relevant point is the workflow they describe: a task is created, given an owner and followed in the same Slack conversations the designers already use.